**Q: Can I print Anthropic Python SDK spans locally while also shipping them to my backend, or must I choose one?**

Both work together. In OpenTelemetry, a tracer provider creates spans and gives them to span processors, which forward them to exporters, and a single provider can hold more than one processor. The Claude Cookbook tracing notebook (October 13, 2026, when this tracing was in beta) uses an in-memory exporter for printing and adds an OTLP exporter only if `OTEL_EXPORTER_OTLP_ENDPOINT` is set:

```python
import os
from opentelemetry import trace
from opentelemetry.exporter.otlp.proto.http.trace_exporter import OTLPSpanExporter
from opentelemetry.sdk.trace import TracerProvider
from opentelemetry.sdk.trace.export import BatchSpanProcessor, SimpleSpanProcessor
from opentelemetry.sdk.trace.export.in_memory_span_exporter import InMemorySpanExporter

provider = TracerProvider()
memory_exporter = InMemorySpanExporter()
provider.add_span_processor(SimpleSpanProcessor(memory_exporter))
if os.environ.get("OTEL_EXPORTER_OTLP_ENDPOINT"):
    provider.add_span_processor(BatchSpanProcessor(OTLPSpanExporter()))
trace.set_tracer_provider(provider)
```

With the variable set, the same spans go to both exporters.